`getCostBasisStrategyByDate` is the GraphQL query that the tres-cost-basis skill, part of the TRES Finance plugin for Claude Code, runs to show an organization's cost basis strategy. Its `response` contains two things: `defaultStrategy`, and `strategyPeriods`, a list of date-specific overrides in which each entry has a `startDate`, an `endDate` and a `strategy`.

```graphql
query GetCostBasisStrategyByDate {
  getCostBasisStrategyByDate {
    response {
      strategyPeriods {
        startDate
        endDate
        strategy
      }
      defaultStrategy
    }
  }
}
```